**The install's `openssl` command, run again for renewal**

The `openssl` command in the install step "Create the sandboxes' namespace and certificate" is also where certificate renewal begins for self-hosted Claude Managed Agents on Kubernetes. To renew the dispatcher's certificate, which is valid for 825 days, return to that step and repeat the `openssl` command together with the two `kubectl` commands that follow it. Finish by restarting the dispatcher:

```bash
kubectl -n cma rollout restart deployment/cma-dispatcher
```